A setup script for a theme-park group's queue-guide assistant has a step that reads "ask someone whether event recording is live". The developer wants to replace it with a check that gives a definite answer.

The assistant runs in a Claude Console organization linked to a Claude Enterprise parent, and that organization has accepted the Enterprise Frontier Safeguards (EFS) and Enterprise Data Controls terms. Two checks confirm that the Compliance API is on.

For the script, call the Admin API's Get Compliance Settings endpoint with the Console Admin API key created after the terms were accepted. In the response, `state.type` is `enabled`.

For a person, open the Compliance page in the Claude Console at `platform.claude.com/data-controls/compliance`. The **Compliance API** toggle there is locked on, since an organization with EFS can't turn the API off itself.